Skills 1 to 4 open the nine-skill framework of scientific-problem-selection, a skill in Anthropic's Bio-Research plugin. Skill 1, Intuition Pumps, generates high-quality research ideas and produces a Problem Ideation Document in about 1 week. Skill 2, Risk Assessment, identifies and manages project risks and produces a Risk Assessment Matrix in 3-5 days. Skill 3, Optimization Function, defines success metrics in an Impact Assessment Document over 2-3 days. Skill 4, Parameter Strategy, decides what to fix versus keep flexible and yields a Parameter Strategy Document in 2-3 days.